**Does the saved agent pick up a change made during a session?**

It does not. Picture a developer who tightens a tool's permission policy partway through one Claude Managed Agents session (beta) and then inspects the underlying agent: the old policy is still there. The same would be true of a modified web setting on a tool or an added MCP server. These changes are session-local updates to `agent.tools` and `agent.mcp_servers`, made without producing a new version of the agent and accepted only when the session is `idle` with no workflow run open.